# Design note: outcomes of an invite cleanup job

This note covers a scheduled job that withdraws pending invitations to our organization. The job calls the Claude API's Delete Invite endpoint, `DELETE /v1/organizations/invites/{invite_id}`, once for each Invite ID on its input list. Deleting a pending invite is the purpose of that endpoint, so the list should contain pending invites.

The job sorts every response into one of three outcomes.

| Outcome | How the job recognizes it | What the job records |
|---|---|---|
| Deleted | `type` is `"invite_deleted"` | The value of `invite_id` |
| Endpoint-specific error | HTTP 403, with `error.details.error_code` equal to `sandbox_egress_restricted` | The code and the Invite ID |
| Other error | Any other failure | The status and the full body |

**Why success records use `invite_id`.** The success object also includes a string named `id`, which always matches `invite_id`. Since `id` is deprecated, the job does not depend on it.

**Why the second row checks the body.** `sandbox_egress_restricted` is delivered inside the response body, nested under `error`, then `details`, then `error_code`. The job matches on that value together with the 403 status.

**Why a third row exists.** A handler that knew only `sandbox_egress_restricted` would be incomplete. Like any Claude API method, Delete Invite can return the general HTTP errors as well, so the job needs a fallback branch that keeps enough detail for someone to investigate.